Boxes drawn in the wrong spot, with every API call succeeding, can be the symptom of leftover rescaling math after a switch to Claude Haiku 5.5. Nothing fails loudly, so error monitoring will not catch it. Earlier Haiku models downscale images at the standard tier's thresholds, while Claude Haiku 5.5 downscales above 2,576 pixels or 4,784 visual tokens. Point and bounding-box conversion should rely on those two numbers, the model's long-edge and visual-token limits.